Ivan's coding agent clears old tool output, but he wants three refinements: skip trivial cleanups, never touch the project notes, and also drop the bulky arguments sent to tools.

The `clear_tool_uses_20250919` context management edit in the beta Messages API covers all three:

```json
"context_management": {
  "edits": [{
    "type": "clear_tool_uses_20250919",
    "clear_at_least": {"type": "input_tokens", "value": 5000},
    "exclude_tools": ["read_notes"],
    "clear_tool_inputs": true
  }]
}
```

With `clear_at_least`, context is modified only if at least that many tokens can be removed, here 5000. `exclude_tools` lists tool names whose uses are preserved from clearing, such as Ivan's own `read_notes` tool. `clear_tool_inputs` accepts either a boolean, for clearing all tool inputs, or an array of strings listing specific tool inputs to clear.